**Q: My understanding is that the opt statuses for numbers on a Zoom Phone SMS campaign are read-only over the API. Correct?**

That is mistaken: they can be updated as well as read. The Zoom Phone API reference in the partner-built Zoom plugin of anthropics/knowledge-work-plugins lists two methods on one path under its SMS Campaign tag:

```
GET   /phone/sms_campaigns/{smsCampaignId}/phone_numbers/opt_status
PATCH /phone/sms_campaigns/{smsCampaignId}/phone_numbers/opt_status
```

`GET` lists the opt statuses of phone numbers assigned to the SMS campaign, under the operation ID `getNumberCampaignOptStatus`. `PATCH` updates the opt statuses of those assigned numbers, under the operation ID `updateNumberCampaignOptStatus`. In both, `{smsCampaignId}` identifies the campaign, and the path contains no individual phone number ID.